A florist wholesaler's assistant carries arrangement guides pasted into its prompt and reaches the stock system through a relay that the developer wrote. He plans to replace both and wants to know how the replacements treat data.

Three Claude Platform features are candidates. Agent Skills are used through `/v1/skills` or `skills` in `/v1/messages`. The MCP connector is used through `mcp_servers` in `/v1/messages`. MCP tunnels, at `/v1/tunnels`, are a research preview.

Data from Agent Skills and from the MCP connector is retained according to Anthropic's standard policy. In the Messages API, none of the three is eligible for zero data retention (Legacy ZDR or the beta EFS ZDR) or for HIPAA readiness. An organization with ZDR should treat data handled by these features as outside its arrangement, even when requests succeed. One with HIPAA readiness should not send protected health information through them.